Instances of `Anthropic::Client` carry two different concurrency guarantees in the Anthropic Ruby SDK. The first is unconditional: they are threadsafe, so several threads can send Claude API requests through one instance. The second has a condition: an instance is fork-safe only when it has no in-flight HTTP requests, meaning requests that have started and not yet finished.